A clinic administrator browsing Anthropic's Operations plugin asks a simple question: does it say anything about medical information in the United States?

It does, in the compliance-tracking skill. That skill tells Claude to help track compliance requirements and prepare for audits, and its table of five common frameworks includes HIPAA. According to the skill, HIPAA focuses on healthcare data in the US. The key requirements it lists are PHI protection, access controls and audit trails; PHI appears in the table by its initials alone. HIPAA is not one of the six quoted trigger phrases in the skill's description, but the description also covers a user who needs help tracking, preparing for or documenting compliance activities. The administrator finds the row in `operations/skills/compliance-tracking/SKILL.md`.